An engineering manager named Tomasz has a developer who wants to spend Friday afternoons on the rebuild of the Model Context Protocol (MCP) inspection tool. Tomasz asks why a debugging tool needs a whole committee rather than one maintainer, and what that committee actually produces.

The MCP Inspector V2 Working Group delivers two things. The first is Inspector Core, a shared architecture meant to maximize code reuse across the Web, CLI (command-line) and TUI (terminal UI) Inspector implementations. The second is a comprehensive testing apparatus. The effort requires cross-maintainer collaboration because it spans UI, protocol tooling and test infrastructure, and no single maintainer owns all three areas. Tomasz's developer would therefore be contributing alongside several maintainers in the `modelcontextprotocol/inspector` repository.